**Q: I wrote a generic helper that accepts `*pagination.Page[T]`. It takes my model list fine, but the compiler rejects my file list. Don't all the List calls return the same type?**

They don't. List methods in the Anthropic Go SDK use two pagination types, `pagination.Page` and `pagination.PageCursor`. For these four methods, the return types, each paired with an `error`, are:

- `client.Messages.Batches.List`: `*pagination.Page[anthropic.MessageBatch]`
- `client.Models.List`: `*pagination.Page[anthropic.ModelInfo]`
- `client.Files.List`: `*pagination.PageCursor[anthropic.FileMetadata]`
- `client.Skills.List`: `*pagination.PageCursor[anthropic.Skill]`

A helper typed to `*pagination.Page[T]` therefore accepts the results for message batches and models. The results for files and skills need a parameter typed to `*pagination.PageCursor[T]`.